**Q: I've been told that once Anthropic took Compliance API session transcripts out of beta, the Excel and Outlook transcripts became generally available too. Is that right?**

No. The Compliance API's local session endpoints do return transcripts of Claude for Microsoft 365 sessions in Excel, PowerPoint, Word, and Outlook, and they also return transcripts of Claude Science sessions. Anthropic's claude.com changelog describes that coverage as in beta for Enterprise organizations. The general availability announcement applied to Cowork and Claude Code sessions only. An Enterprise organization can therefore retrieve a Claude Science transcript or a transcript of a Claude session in Word through the local session endpoints, but that retrieval is a beta feature, while Cowork and Claude Code transcripts are the generally available part.